Dana looks after a mixed fleet of Windows, macOS and Linux computers at an architecture firm. The configuration that moves Claude Desktop from the firm's cloud provider to Claude Enterprise is ready, and she is tempted to push it everywhere on Friday evening.

The migration is meant to go out in stages. Dana deploys to a few computers on each operating system, and only then to the rest.

Her policy sets `allowedWorkspaceFolders`, a folder list that also applies in Claude Enterprise and limits which folders the migration brings. That adds a check before the wider rollout: on the pilot computers, she opens a migrated project and a session inside it and confirms that the files are present. Changing or removing the list later doesn't bring back folders that were left out, so users would have to attach them again. She also sends users their migration steps.